An open-source project ships a Claude-powered tool that writes release notes. Its maintainers want any contributor to rebuild the quality report from a plain checkout, with no extra setup step to fetch tooling.

Their eval was built with `/claude-api build-eval`. By default, the script that turns results into `report.html` lives with the claude-api skill, so a contributor has to run a `/claude-api` command to extract it first. To make the committed eval fully self-contained, the maintainers copy `shared/evals/report/build-report-lite.mjs` from the skill's base directory into the committed eval directory. This lite report builder is 15 KB and has no dependencies, so it adds little to the repo.

A contributor then runs the copied file with `node`, passing it the artifact directory `.claude/hillclimb/<flow>/`, and gets the report without loading the skill.